**Code review: adding Claude Code to a repository's CI**

The pull request adds a skill file and a CI step.

```markdown
# Release notes skill
---
description: Draft release notes from recent changes
---
Always run the linter after editing a file.
```

```bash
claude --print "Draft release notes"
```

**Comment 1, on the skill file.** The YAML block is frontmatter, and its opening `---` must be the file's first line. Move the heading below the closing `---`, where everything is treated as the instructions. Skills, subagents, output styles, and rules all read configuration this way, but each type accepts its own fields: `description` fits a skill, and `tools` is a subagent's field.

**Comment 2, on the linter sentence.** A step that must always happen belongs in a hook, a user-defined handler that Claude Code executes automatically. Hooks are deterministic and fire at fixed lifecycle points, such as after a file edit, before a tool runs, or at session start, rather than at the model's discretion. Specify three levels: the hook event (the lifecycle point), the matcher (which events fire it), and the hook handler (what runs). A shell command suits a linter, though an HTTP endpoint, MCP tool, LLM prompt, or subagent can also be a handler.

**Comment 3, on the CI step.** `--print`, or `-p`, starts non-interactive mode, formerly headless mode, which runs one prompt and exits. The run is saved as a resumable session unless you add `--no-session-persistence`. The Agent SDK is the Python and TypeScript equivalent.

**Comment 4, on tone.** To change response behavior, tone, or format, consider an output style. A custom one adds its own instructions and can omit the default software engineering instructions, whereas CLAUDE.md adds project context alongside the defaults.